**Out-of-order or slow transcripts from S3**

Transcript entries that come back from S3 in the wrong order can stem from clock skew: when several instances write to one session and their clocks differ by more than 1 second, part files may sort incorrectly, because the client's wall clock sets the sequence. NTP or one writer per session prevents it. Slow reads have another cause, as latency rises linearly for sessions with over 1000 part files even though pagination stays correct; consider compacting periodically. Both behaviors belong to `load()` in the reference S3 `SessionStore` adapter of the Claude Agent SDK for TypeScript.